Owen is wiring up a Python client for a logistics dashboard. He has written two handler functions, one for text updates and one for numeric updates from a slow tool, and he assumes both get attached in the same place.

They attach at different points. In a Model Context Protocol (MCP) client built on the Python MCP SDK, the logging callback, which handles log messages from the server, is provided when the client session is created:

```python
ClientSession(read, write, logging_callback=logging_callback)
```

The progress callback, which handles progress updates, is provided on each individual tool call:

```python
await session.call_tool(
    name="add",
    arguments={"a": 1, "b": 3},
    progress_callback=print_progress_callback,
)
```

This arrangement gives Owen the flexibility to treat the two notification types differently, registering logs once for the session and choosing progress handling call by call.